**Q: Can I quietly switch on new connectors in Claude Enterprise, or do people need a heads-up?**

Give them a heads-up. Connectors are the most visible change you'll turn on, because members notice right away when Claude can suddenly access data directly. Announce each connector as it becomes available, and spell out what changes and what doesn't: the connector is now available to them, and each member still chooses whether to turn it on. Tell people where to ask for more, too. Requests for new connectors should be routed through your organization's named access owner.